**Where do I see which services I've already hooked up to Claude?**

Open the **Your connectors** page at https://claude.ai/customize/connectors/yours. It lists the MCP connectors you have added to Claude. An MCP connector is the link between Claude and an external service, such as your files, calendar, issue tracker, or an internal API, and it lets Claude read from that service and act in it. If you can't remember whether you added your calendar or your issue tracker, that page answers the question. To add a new connector, go to **Customize** in the sidebar of claude.ai or the Claude desktop app, or **Plugins** if the sidebar shows that instead.